For a tool that turns merged pull requests into changelog entries, a developer wrote a comparison template with two fixed slots. The first is headed "Baseline (current prompt)" and the second "Candidate". A grading model called through the Claude API picks the better entry for each case.

That template exposes the LLM judge, the model doing the grading, to two biases at once. The fixed slots invite position bias, where the order of the responses sways a pairwise verdict. Handle it by randomising, for each case, which response appears as A and which as B. The alternative is to score both orders and average the results.

The headings invite label deference, where the judge leans on what a response is called. Present the entries simply as A and B, and never reveal which one is the "reference", "baseline" or "human" response.